### Billing customers per page fetched

*I planned to pass web fetch charges through to my users by multiplying `web_fetch_requests` by a unit price. Will that counter in Claude Managed Agents work for it?*

It won't, and there is no metered fetch charge to pass through. Web fetch is not metered in Managed Agents, so `web_fetch_requests` is informational and currently always 0, however many pages the agent retrieved. It lives in the `server_tool_use` counts of the `session.usage` event, where the other count is `web_search_requests`. Don't read the zero as evidence that the agent fetched nothing. For what the session cost overall, use the `list_cost` object in the same event.